**What does the "Runs code" label mean when I upload a plugin in Claude for Government?**

It is a warning. When you drop a file into **Add plugins** on the **Plugins** card (under **Settings > Config** in the Claude for Government admin portal), the upload preview shows **Runs code** if the plugin can execute code on a member's machine. Two examples of what triggers it are hooks, which a plugin author sets to run automatically at defined points in a session, and an MCP server that the plugin declares.

The label doesn't go away once the upload is finished. After the plugin is added, its row on the **Plugins** card still carries the **Runs code** marker, so you can see later which of your delivered plugins are able to run code.